Discovering public companies, consulting their filings and financial statements, and looking at segments, KPIs (key performance indicators), prices, capitalization and ratios are among the research tasks that one Claude marketplace plugin addresses. The data and research are source-linked and come by way of the production Fiscal.ai MCP. Within the Fiscal.ai plugin for Claude, the included component that handles this work is called "fiscal".